A school-bus routing company connects its agent to Slack and GitHub. The developer has begun writing a lookup table that says which token belongs to which service, plus a background task to renew tokens, and asks where both pieces should run.

Neither is needed with Claude Managed Agents. Credentials for MCP servers, which connect an agent to third-party services, are kept in a vault. The company can use a vault it already has or make a new one with `vaults.create()`. It then calls `vaults.credentials.create()` for each MCP server that the agent config declares, here Slack and GitHub.

Each MCP credential is matched to its server by URL, which covers what the lookup table was for. MCP credentials also refresh automatically, so the renewal task goes away. Vault credentials are write-only.